Someone reviewing contracts might ask which agreement covers a company's use of safeguards for Claude while those safeguards are still in beta. The governing document is the company's agreement with Anthropic, for instance the Service Specific Terms, the Internal use only terms, and the Commercial Terms of Service. The beta feature offered under those terms is Enterprise Frontier Safeguards (EFS).